**Retiring an old environment key by its ID**

After all workers of a self-hosted Claude Managed Agents environment have moved to a new key, the previous one can be revoked. Revocation identifies the key by its ID, such as `etok_01AbCdEfGhIjKlMnOpQrStUv`, so look that up first. With the server API key in `ANTHROPIC_API_KEY` and a port-forward to the server running, the admin CLI `cma-server-admin` does the lookup with `list-keys` and the revocation with `revoke-key`:

```bash
echo "$ANTHROPIC_API_KEY" | ./cma-server-admin list-keys \
  -base-url http://127.0.0.1:8400 -env <environment-id> -key-file -

echo "$ANTHROPIC_API_KEY" | ./cma-server-admin revoke-key \
  -base-url http://127.0.0.1:8400 -env <environment-id> \
  -key-id <key-id> -key-file -
```